**Two Anthropic organizations, one AWS account: does EFS allow that?**

*Our company runs two separate Anthropic organizations, and our cloud team would rather not open another AWS account. Could both just point at the same S3 bucket too?*

Sharing the account is fine, but sharing the bucket is not. For Enterprise Frontier Safeguards (EFS), which is in beta and writes data to storage you own, several Anthropic organizations can keep their storage in a single AWS account. Each organization needs a bucket of its own, and each of those buckets needs its own KMS key. Using a bucket also ties it to one organization. For your setup, that means one AWS account holding two buckets and two KMS keys, one pair for each organization.